A finance lead at a startup is worried that problems in a new entity's data will slip past during setup. He can picture an asset showing less than zero, or one with no price in ordinary currency, and nobody noticing.

The `tres-onboarding` skill in the TRES Finance plugin for Claude Code addresses this during Step 5, the cost basis step. In that step Claude invokes the `tres-cost-basis` skill, which triggers the calculation and surfaces per-asset results along with financial issues. The onboarding skill then tells Claude to review any financial issues that surface, and it names two examples: negative balances and missing fiat prices.

The review is part of Step 5 itself, so it comes before Claude moves to Step 6, the export of unidentified addresses.